Catching vulnerabilities before they reach production, from within the workflows a team already uses, was the goal Anthropic gave for a launch on August 6, 2025. Its reasoning was that developers lean more and more on AI to ship quickly and to build systems of greater complexity, and that this raises the importance of secure code. The features released for this purpose were the automated security reviews in Claude Code: a `/security-review` command and a GitHub Actions integration.